**Naming the workspace on Claude Platform on AWS**

*The AWS URL for updating a Managed Agents deployment has a region and a deployment ID, but nothing about my workspace. How do I say which workspace I mean?*

Use a header. When you call the beta Update Deployment endpoint on Claude Platform on AWS, the workspace is identified with `anthropic-workspace-id`:

```bash
-H "anthropic-workspace-id: $ANTHROPIC_AWS_WORKSPACE_ID"
```

Set `$ANTHROPIC_AWS_WORKSPACE_ID` to your workspace's ID. The URL stays `https://aws-external-anthropic.$AWS_REGION.api.aws/v1/deployments/$DEPLOYMENT_ID`, with no workspace segment in it. This header is separate from authentication, which on AWS uses SigV4 signing with your access key ID and secret access key, plus the session token in `x-amz-security-token`. Keep `anthropic-beta: managed-agents-2026-04-01` on the request as well.